**Project timeline: from empty repository to release with Claude for Foundation Models**

This plan follows a small Swift team building a language-learning app on Claude for Foundation Models, the package that offers Claude through Apple's Foundation Models framework.

**Phase 1: toolchain.** Install Xcode 27 and target iOS 27, macOS 27, visionOS 27 or watchOS 27. All of these are betas, and those four OS releases are the ones whose Foundation Models framework accepts server-side language models. The package carries a beta label of its own, so leave room in the schedule for API changes during the beta.

**Phase 2: see it work.** The `anthropics/ClaudeForFoundationModels` repository ships a runnable command-line program in `Examples/ClaudeExample`. It streams one chat turn into the terminal, and with the `--search` flag that turn can use server-side web search. The machine running it must be on macOS 27.

**Phase 3: add the dependency.** Either choose **File** > **Add Package Dependencies…** in Xcode and paste the repository URL, or edit `Package.swift`:

```swift
dependencies: [
  .package(url: "https://github.com/anthropics/ClaudeForFoundationModels.git", from: "0.1.0")
]
```

**Phase 4: daily development.** App Attest, one of the authentication routes for released apps, is unusable in the Simulator. To build without it, get a Developer API key scoped to one workspace from the Claude Console.

**Phase 5: pick the release setup.** Shipping requires either App Attest or a proxy running on the team's own back end. Make this choice early. A team that selects App Attest should look into models and data retention before it chooses a Claude model, which means the authentication decision comes ahead of the model decision.